**Q: If I already have a certificate ID, I can fetch an MCP tunnel certificate from the Claude API with that ID alone, correct? No tunnel ID needed?**

No, the path takes both. Get Tunnel Certificate, in the Claude API's beta organization Tunnel Certificates endpoints, nests the certificate under its tunnel:

```
GET /v1/organizations/tunnels/{tunnel_id}/certificates/{certificate_id}
```

You fill in `{tunnel_id}` for the tunnel and `{certificate_id}` for the specific certificate. Dropping the final `{certificate_id}` segment gives you the path of List Tunnel Certificates, which is a separate GET operation. Get Tunnel Certificate is marked deprecated, a status it shares with the create, list and archive operations in the same group.